# Keys, tokens, and grants in self-hosted Claude Managed Agents: a short glossary

With self-hosted Claude Managed Agents, you run the server, its database, and the sandboxes. Workers are programs that take work from the server and run the agent's shell and file tools in those sandboxes. Each credential that the server accepts was set or created by you, issued by your identity provider, or generated by the server itself.

**Server API key.** Its reach is the whole deployment, with no environment excluded. Callers who hold a role have a comparable reach for running sessions: they can start one in any environment and use the network and files available to its workers.

**Environment key.** Whoever holds it can read events and post tool results for all sessions in that environment. Agent-run code can present any credential found in its sandbox, and roles do not restrain those calls. Keep this key outside the sandbox, and use one sandbox per session.

**Worker token.** The server hands one to a worker with each piece of work. It is an example of a server-generated credential.

**Gateway key.** The egress gateway is an optional proxy between sandboxes and the internet. Its key is what the server's gateway listener asks for. That listener is off by default, uses port 8410, speaks plain HTTP, and answers with stored credential values, so only the gateway should reach it. The Compose stack and the server Helm chart enforce that limit, and other setups must enforce it themselves.

**Workload authorization grant.** It names the agent and no user. Its contents are the agent's ID, a tenant ID, a workspace ID, and any scope and `aud_tenant` (authorization server tenant) set on a `wag` vault credential. The documented grant setup always uses `default` for the tenant and workspace IDs.